A recruiter wants one habit that will keep an AI assistant from charging ahead on a misunderstood request, such as compiling interview notes into the wrong kind of document. Austin Lau, growth marketing lead at Anthropic, named his pick in a June 3, 2026 article on Claude Cowork, the workspace in the Claude desktop app where users delegate multi-step tasks. Making Claude ask questions before it starts is, he said, the single most useful habit he has built. He suggests including this line in the prompt:

```
Before we begin, repeat my ask back to me so we're aligned, then ask me as many clarifying questions as you have.
```

The line requests two things: a restatement of the task, and then questions. Lau's reason is that the questions surface details the user didn't think to specify. The recruiter can add it to her description of the document she wants.